**Measured effects of the Claude Opus 5.6 refusal note**

The refusal note is text sent in a `user` message to tell Claude Opus 5.6 that a safety classifier stopped its response and that it should assume the stop was right. Anthropic's testing found a benefit and a cost. The model argued with refusals less often, but it became more likely to leave other parts of the stopped request unfinished. The note doesn't prevent repeat refusals: a conversation that keeps the refused request can be refused again until you reset its context.